**Reference: the tools of the august connector**

august's listing in the Claude plugin marketplace names 24 tools for working with digital twins, the data-trained stand-ins that august builds for a company's users. The table sorts them by the subject in their names.

| Subject | Count | Tools |
|---|---|---|
| Surveys | 7 | `design_survey`, `create_survey`, `get_survey`, `get_survey_progress`, `get_survey_results`, `cancel_survey`, `list_surveys` |
| Focus groups | 5 | `create_focus_group`, `add_focus_group_stimuli`, `end_focus_group`, `get_focus_group_results`, `list_focus_groups` |
| Segments | 5 | `create_segment`, `get_segment`, `get_segment_members`, `list_segments`, `archive_segment` |
| Questions and conversations | 3 | `ask_question`, `get_interview_transcript`, `list_conversations` |
| Organizations | 2 | `create_organization`, `list_organizations` |
| Figma | 2 | `ask_question_about_figma`, `get_figma_connection` |

The names follow a few patterns that make them easier to remember. Four objects have a create tool: the focus group, the organization, the segment and the survey. Those same four objects each have a list tool, and conversations have one too, which makes five list tools.

Three tools use a different verb for closing something out. The focus group tool is `end_focus_group`, the survey tool is `cancel_survey`, and the segment tool is `archive_segment`.

Results tools exist for two formats, `get_focus_group_results` and `get_survey_results`, while the interview format has `get_interview_transcript`. Two names begin with "ask": the general `ask_question` and the Figma-specific `ask_question_about_figma`.